One quarter of the footprint or one thirty-second of it is what an embedding can shrink to when its 32-bit floats are swapped for smaller numbers. The 4x saving in storage, memory and costs comes from 8-bit integers, while the 32x saving comes from 1-bit binary values. This conversion to lower precision is called quantization. For Voyage AI embeddings (numerical representations of text used to measure semantic similarity), a developer asks for it through the `output_dtype` parameter, which works only on supported models.